A house cleaner has a question that touches on her immigration situation and a possible legal dispute with an employer. She wonders whether the chat tool from her workers' organization will answer it outright. Ask Aya, built on Claude by the National Domestic Workers Alliance (NDWA), is designed to send such questions to people. The NDWA team built guardrails so that Ask Aya does not stray into the unauthorized practice of law or sensitive immigration questions. It refers workers instead to attorneys, local affiliates, or NDWA's fully staffed worker experience team. Anthropic's case study calls the tool's behavior in high-stakes moments the hardest evaluation work. Laura Liibbe, NDWA's Senior Director of Product, said, "We are legitimately getting in contact with people based on those referrals."